**Q: Is it true the header on commercial-legal outputs depends on whether I told setup I'm a lawyer?**

Yes. In the commercial-legal plugin (anthropics/claude-for-legal), the cold-start interview asks who will use the plugin day to day, and that answer feeds the work-product header on every /review, /amendment-history and /renewal-tracker output. A lawyer gets "PRIVILEGED & CONFIDENTIAL — ATTORNEY WORK PRODUCT". A non-lawyer gets "RESEARCH NOTES — NOT LEGAL ADVICE", and the change goes beyond the header: the outputs themselves are framed as research.